A translation agency has its glossary tools on Kubernetes and its project tracker on a few Docker hosts. After a certificate swap on both, the developer needs a signal that the old certificate is out of use.

For a Claude Enterprise MCP tunnel whose certificate authority (CA) is being replaced, the signal depends on the install. On Helm, the rollout must have ended and this must show no old pod:

```bash
kubectl -n mcp-tunnel get pods -l app.kubernetes.io/component=gateway
```

On Docker Compose, rerun this from the deployment directory until it shows `TLS certificate reloaded` with a time after setup ran:

```bash
docker compose logs --since 1h mcp-proxy
```

If the line is missing after 2 minutes, create the proxy and tunnel client containers again instead. Hosts that were added to the install each need a copy of the new certificate.